**Q: The marketing plugin ships with a `.mcp.json`. So I'm locked into the servers listed there, correct?**

No. In the marketing plugin from Anthropic's GitHub repository anthropics/knowledge-work-plugins, the `.mcp.json` file pre-configures specific MCP servers, but any MCP server in the same category works. A category is a type of tool, such as chat, design or email marketing, and the plugin files refer to it with a placeholder like `~~email marketing`. For email marketing, the included server is Klaviyo, and the plugin's `CONNECTORS.md` names Mailchimp, Brevo and Customer.io as other options. For chat, Slack is included and Microsoft Teams is listed as another option.